**Per-group policies and their rank in the Claude Desktop Admin API**

Permission policies for specific groups in a Claude Desktop deployment are stored as a ranked list, and the top-ranked policy comes first. Every item pairs a `group_id` with its own `config`. An administrator can write a policy for a group that doesn't exist yet: the write is accepted, and the policy affects no one until a group with the matching ID exists. In the Admin API's `desktop_config` document, this list is `entries`, inside the `group_settings` object.